**Q: Every time a team gets a Claude workspace, someone edits its rate limits by hand in the Console. It's tedious. Which HTTP call replaces that?**

Use the Rate Limits API, part of the Claude Admin API, and send a `POST` to this path:

```
/v1/organizations/workspaces/{workspace_id}/rate_limits/{rate_limit_id}
```

One request sets or clears the workspace's limits for a single rate limit group, the one identified by `rate_limit_id`, so changing several groups takes several requests. Authenticate with a Console Admin API key, an access token with the `org:admin` scope, or a personal or service account key scoped to the organization. Workspace-scoped keys don't work.

Check your platform before you build the automation: setting workspace rate limits is not available on Claude Platform on AWS.